An architecture firm's Ruby tool uploads floor plans for Claude to review, using `client.beta.files`. Two deployments run what looks like the same code, yet they get differently shaped file records back. One was recently upgraded to Ruby SDK 1.67.0, and the other has middleware that attaches a fixed list of headers to every call.

An SDK change of August 27, 2026 explains the split. From Ruby SDK 1.67.0, `client.beta.files` stopped sending the `files-api-2025-04-14` beta header and began returning the same shapes as `client.files`. The same happened in Python SDK 1.2.0, TypeScript SDK 0.122.0, Go SDK 1.68.0, Java SDK 2.59.0, and C# SDK 12.44.0.

A request that still sends `files-api-2025-04-14` keeps getting the beta shapes. To make both deployments agree, the firm runs 1.67.0 or later in each, removes that header from the middleware, and parses the `client.files` shapes.